Workloads on the Claude API that force a tool choice, use structured outputs, or set `thinking.type: "enabled"` cannot bridge pauses by replaying a request to refresh the 5-minute prompt cache, and the 1-hour duration is their alternative. Claude Fable 5.2 and Claude Fable 5.1 running default adaptive thinking are fine. The restriction comes from the keep-alive format itself: those three settings cause rejection when combined with `max_tokens: 0`.